**Fixing "GitHub isn't connected to your Claude account"**

This Claude Code error blocks a cloud session launch because your Claude account has no working GitHub connection. There are two ways to resolve it. Run `/web-setup` in Claude Code, which connects your GitHub CLI login to your Claude account, or connect an account on the web at https://claude.ai/connect-github. After connecting, give it a minute and then rerun the command that was refused, such as `/autofix-pr`.